A video-rendering assistant starts long jobs through a tool, and the application answers those calls with `status: "running"`. The developer has tightened every setting for trimming old tool output, yet these calls and their results remain in the context. He wonders which option he missed.

He missed none. On the Claude API, tool result clearing (`clear_tool_uses_20250919`) is a strategy of context editing, the beta feature enabled by the `context-management-2025-06-27` header that clears history server-side. It has five configuration options: `trigger`, `keep`, `clear_at_least`, `exclude_tools` and `clear_tool_inputs`. None of them clears a tool call that was answered with `status: "running"`, and none clears that call's results.

Lowering `trigger`, reducing `keep` or enabling `clear_tool_inputs` therefore will not remove the render calls. He should count those calls and results as content these options leave in place, and he has no need to list the tool in `exclude_tools` to protect them.